A chess coach's prototype annotates student games with Claude. It was written in Python and is now becoming a TypeScript web service. The old handlers ran in the order `NotFoundError`, `RateLimitError`, `APIStatusError`, `APIConnectionError`, and a line-by-line translation breaks in two places.

First, the Anthropic TypeScript SDK has no `APIStatusError`, so the fallback becomes `Anthropic.APIError`. Second, `APIConnectionError` is a subclass of `APIError` in TypeScript, so it must be tested earlier or the fallback takes network failures too. Python can leave it last because there it is a sibling of the fallback class.

```typescript
try {
  // Claude API call
} catch (e) {
  if (e instanceof Anthropic.NotFoundError) {
    // 404
  } else if (e instanceof Anthropic.RateLimitError) {
    // 429
  } else if (e instanceof Anthropic.APIConnectionError) {
    // network failure
  } else if (e instanceof Anthropic.APIError) {
    // everything else
  }
}
```